A voice kiosk at a botanical garden reads Claude's replies aloud. Staff want the model's reasoning saved to a log, while visitors hear just the answer. The developer is about to ask the model for a divider line and split the string on it.

No splitting is needed: the Claude API already returns the two as separate content blocks. In the Python SDK, iterate over `response.content` and check `block.type`. A `"thinking"` block carries the reasoning in `block.thinking`, and a `"text"` block carries the answer in `block.text`.

```python
log_lines, spoken = [], []
for block in response.content:
    if block.type == "thinking":
        log_lines.append(block.thinking)
    elif block.type == "text":
        spoken.append(block.text)
```

On Fable 5/5.1/5.2, Mythos 5/5.1/5.2, Opus 4.7+ and Sonnet 5+, the thinking text is empty by default; request it with `thinking={"type": "adaptive", "display": "summarized"}`.